**Q: Max number of domains in a Managed Agents allowlist?**

64 per list. In Claude Managed Agents (beta), each `allowed_domains` list (the only hosts a tool can reach) or `blocked_domains` list (hosts a tool can never reach) holds at most 64 domains. The cap applies to lists on both the `web_search` and `web_fetch` entries of the agent toolset.

The limit is counted per list, and each tool carries its own list. This cap is one of the ways Managed Agents differs from the Messages API, which uses the same field names. A 100-domain list will not fit in a Managed Agents toolset entry, so count your entries before you port a Messages API configuration.